A double-brace placeholder like `{{name}}` in "URL" or "Headers", a rule in "Tool policy", or anything in "Headers helper script" keeps an MCP server out of the Claude for Microsoft 365 add-in. So does an "OAuth" value other than "None" or "Auto-register (dynamic client registration)". The "Transport" must be "Streamable HTTP", and "SSE (legacy)" qualifies only when the server accepts Streamable HTTP too. Admins check these settings in the Enterprise Admin Console, on the Connectors page under Desktop 3P, in "Managed MCP servers".